# Before and after: an invoice extraction request rewritten for Claude Fable 5.2

An invoice extractor written for Claude Opus 5 turns thinking off and forces a call to its `record_invoice` tool to get JSON that matches a schema.

**Before**

```json
{
  "thinking": {"type": "disabled"},
  "tool_choice": {"type": "tool", "name": "record_invoice"}
}
```

Claude Fable 5.2 rejects both fields with a 400 error. Thinking can't be disabled, and `{"type": "enabled"}` with `budget_tokens` fails too, because adaptive thinking is always on. Forced tool use isn't supported, so the named `tool_choice` returns `invalid_request_error`, as would `{"type": "any"}`.

**After**

```json
{
  "model": "claude-fable-5-2",
  "thinking": {"type": "adaptive"},
  "tool_choice": {"type": "auto"}
}
```

The `thinking` line can also be dropped entirely. Depth of thinking is now set with the effort parameter, which takes `low`, `medium`, `high`, `xhigh`, or `max`.

Schema-valid JSON comes from one of two features. With strict tool use, `tool_choice` stays on `auto` and you set `strict: true`. JSON outputs are the alternative. Both belong to structured outputs, which Claude Fable 5.2 and Claude Mythos 5.2 don't offer in an organization with customer-managed encryption keys. In that case, leave `strict` out and have the extractor validate the `record_invoice` input in its own code.

**How much of this rewrite other codebases need**

- Claude Opus 5 or an earlier Claude Opus model: both the thinking rule and the tool choice rule are breaking changes.
- Claude Fable 5 or Claude Mythos 5: adaptive thinking was already always on, so just the forced tool use rule breaks.
- Claude Fable 5.1, Claude Mythos 5.1, Claude Opus 5.6, or Claude Opus 5.5: neither rule differs.